**Who runs the MCP SEP review queue, and what does it track about each proposal?**

Release managers maintain the Model Context Protocol (MCP) SEP review queue, which holds SEPs (proposals to change the MCP specification) submitted for review. Each entry records:

- a link to the proposal
- the sponsoring group and its representative
- the sponsor, if one is assigned
- whether the request is for formal review or for pre-review (an early discussion that gives feedback without approving anything)
- the readiness date, roadmap alignment and target review cycle

The queue is at https://voting.modelcontextprotocol.io/p/seps.